**From attachment metadata to actual content**

After listing what is attached to a claude.ai project, a Claude Enterprise integration needs a second request per item to get the content, and the Compliance API splits that job in two. Uploaded files come from Download file content, while plain-text documents come from Get project document content. Both sorts can sit in the same list, so the decision is made entry by entry using the `type` field: `project_file` for the first endpoint, `project_doc` for the second.